Members of a formerly chat-only HIPAA organization on Claude Enterprise may find code execution and file creation, local Cowork, Claude Desktop's Code tab, dynamic workflows, Skills, organization-distributed plugins, and Claude in Chrome switched off. "Automatically approve" mode and "Always allow" for connector tools that make changes are off too. An Owner brings them back in Organization settings, using pages such as Capabilities > Code execution, Claude Code > Desktop, Plugins & skills > Policy, and Capabilities > Tool approvals. Switching a feature on leaves its Business Associate Agreement coverage unchanged. These shutoffs come from applying the unified HIPAA configuration.